`IDENTITY MISMATCH` is what a `source-extract` subagent returns, along with what it saw, when it finds several candidates or a mismatch during the `/pre-meeting` skill of Anthropic's Claude for Financial Advisors plugin. The subagent then stops, since it is instructed never to resolve identity. The main Claude shows the advisor the candidates, confirms and re-dispatches. If the mismatch concerns accounts the advisor already confirmed, there is no new question: Claude re-dispatches with the confirmed set and says the titles need not match. It also verifies that the returned blocks agree on the household before assembling anything.